**Three starting steps toward an AI-native development life cycle**

An organization wondering where to begin making its software development life cycle (SDLC) AI-native can follow a three-step sequence from Anthropic. The first step is agreeing on targets, the second is finding the biggest bottleneck, and the third is fixing that bottleneck with a single team. Anthropic set out these steps, together with prerequisites, on December 17, 2026, in "The path to an AI-native SDLC: where and how to start".